Domain entry updates in Claude Tag are partial. A domain entry, identified by an `apr_` ID, allows or blocks Claude's requests to certain hosts, and its match fields include `hosts`, `ports`, `methods`, and `path_patterns`. An update request through the Claude Tag API (beta, Claude Enterprise organizations only) needs only the fields you're changing. Anything omitted holds its stored value, and the ID stays the same afterward. A list you do send overwrites the stored one, and switching between allow and block requires more fields.